**Analyst here, not much of a coder. I've got a CSV of orders, a JSON lookup table and my notes in a plain text file. Can a Claude agent use all of those together?**

Yes, each of them is supported. In Claude Managed Agents (beta), an agent works with data files (`.csv`, `.json`, `.xml`, `.yaml`) and documents (`.txt`, `.md`), and in fact with any file type. The first step is an upload through the Files API, shown here in Python:

```python
file = client.files.upload(file=Path("orders.csv"))
print(f"File ID: {file.id}")
```

Repeat that for each file, then add one entry per file to the `resources` array when creating the session. That mounts them as read-only copies in the sandbox where the agent works. On Amazon Bedrock, sessions get files without the Files API.